Unconstrained product applications were not yet available in Anthropic's Cyber Verification Program (CVP) at the time the program opened applications for constrained products. The constrained kind covers cyber products on Claude that customers use for defensive security work while being unable to direct the model or see its raw output. Anthropic's announcement in the Claude changelog stated it this way: "Applications for unconstrained products aren’t available yet."